**Q: What does a dream take in, what does it give back, and do I have to supply instructions?**

In Claude Managed Agents, a dream is a run of Dreaming, the batch job that distills past session transcripts into memories. Its `inputs` are what it reads from. In Anthropic's "Agents that remember" workshop, those are an existing memory store plus historical and recent sessions. The `instructions` value is optional: it is a steering prompt that shapes how the dream organizes what it extracts, and the workshop's example is "I am attending CwC, and I want to remember what I've learned." A dream runs asynchronously, and its output is a new memory store.